**Self-test: `curl`, the Claude API and `ant` CLI access tokens**

Each statement concerns a developer who has signed in to the `ant` CLI, the Claude API's command-line tool, with `ant auth login` and now calls the API over HTTP. Decide whether it is true or false, then read the answer.

**1. The CLI's access token may be sent in `x-api-key`.**
False. The `x-api-key` header is reserved for API keys. An access token goes in `Authorization` as a bearer token.

**2. A script must check for expiry before it runs `ant auth print-credentials --access-token`.**
False. The command handles that case. When the active profile's token is already expired, or near expiry, a refresh happens first and the printing second.

**3. Anthropic's example `curl` request to `https://api.anthropic.com/v1/messages` with CLI credentials sets three headers.**
True. They are:

```bash
-H "Authorization: Bearer $(ant auth print-credentials --access-token)"
-H "anthropic-version: 2026-10-21"
-H "content-type: application/json"
```

**4. In that example, the `anthropic-version` header holds the model name.**
False. Its value is `2026-10-21`. The model name, `claude-opus-5-6`, belongs to the `model` field of the JSON body.

**5. An environment variable can override your login, and the CLI can tell you so.**
True. `ant auth status` gives a warning when that is happening. It is also the command that confirms the organization and workspace you are logged in to.